# Corporate launchers in Claude Code

Some organizations require every process on a workstation to start through a mandatory launcher, a program that applies the company's sandbox, network controls or credential injection before the real binary runs. A binary that starts without it violates policy. Claude Code supports this arrangement through the `CLAUDE_CODE_PROCESS_WRAPPER` variable, available in v2.1.208 or later and ignored on Windows. Its value is the launcher's absolute path. When Claude Code needs to start a process from its own binary, it runs the launcher instead and hands over the Claude Code command as arguments.

## Why wrapping the command falls short

An administrator's first idea is often to wrap the `claude` command on `PATH`. That wrapper never sees Claude Code's background service or the agent view sessions that the service hosts, since both start from the binary's direct path and never look up `claude`. Reaching them takes `CLAUDE_CODE_PROCESS_WRAPPER` or the equivalent `processWrapper` setting, which needs v2.1.210 or later.

## Processes that go through the launcher

- The background service, which `claude agents` and background sessions start on demand.
- Both the terminal host and the Claude Code session inside each agent view row, along with the warm standby sessions that the service keeps ready.
- Any session that the service respawns after a crash or an update.
- Claude Code's relaunch of itself to finish installing an update, which includes agent view's restart-for-update action.

Two more groups join the list from v2.1.210: the session processes that Remote Control starts, and the split-pane teammate sessions that agent teams open in tmux or iTerm2. Teammate panes are interactive, not background processes. They are covered anyway, because Claude Code starts them from its own binary.